For an Azure deployment of vault credential storage, a secret name prefix such as `cma-` is valid on a self-hosted Claude Managed Agents server, while `cma/` and `cma_` are not: Azure Key Vault as the store calls for a trailing hyphen. The server puts this text at the front of each secret it creates, and reads it from `secret_store.prefix`. It also has to know the address of the key vault, a URL like `https://my-vault.vault.azure.net`, which goes in `secret_store.vault_url`. The store itself is selected with `secret_store.type: azure_key_vault`.